**Q: If I leave out the page size when fetching chat messages from the Compliance API, I get a small default page, right? That's how most APIs I've used behave.**

Not on this endpoint. When you omit `limit` on the Claude Compliance API's Get chat messages call, `GET /v1/compliance/apps/chats/{claude_chat_id}/messages`, the full result set is returned in one response.

If you want smaller responses, set the optional `limit` query parameter yourself. It is the maximum number of results, with a minimum of 1 and a maximum of 1000:

```
GET /v1/compliance/apps/chats/claude_chat_abc123/messages?limit=200
```

To continue past that page, pass the response's `last_id` as `after_id` on the following request.